Lena, a data engineer, has a Claude task running remotely against a pipeline repository on her company's self-hosted GitHub. She would like to carry on from her laptop, and her current workaround is copying the conversation into a fresh local chat.

Teleport in Claude Code does this properly. It pulls a cloud session into the local terminal, and it works with GitHub Enterprise Server (GHES) repositories on Team and Enterprise plans:

```bash
claude --teleport
```

The directory she runs it from matters. Before loading the session history, teleport verifies that she is in a checkout of the same GHES repository that the cloud session uses. Lena therefore changes into her local clone of the pipeline repository first and runs the command there.